Login restrictions in Claude Code can stop applying once managed settings are computed by a program rather than read directly from the MDM policy or file. The program's emitted `managedSettings` object takes the place of most of what the policy or file contains. To keep sign-in rules in force, repeat the values of `gatewayInternalNetworks`, `forceLoginGatewayUrl`, `forceLoginMethod` and `forceLoginOrgUUID` in that object. The program in question is the policy helper, configured with the `policyHelper` key.